A rejection that Claude's Messages API would issue for an embedded image can surface one step earlier, while the request's input tokens are being counted. In that situation `messages/count_tokens` refuses the block in exactly the way that creating the message would. This matching behavior applies to an embedded image block that sets `"oversized_image": "error"`.